# Problem set: tokens and caching on Claude Sonnet 5.6

Each problem concerns Messages API code that moves to Claude Sonnet 5.6.

**1. A document measures 10,000 tokens on Claude Sonnet 4.6. Estimate its size afterward.**
Roughly 13,000 tokens. Text from Claude Sonnet 4.6, Sonnet 4.5, Sonnet 4 or Haiku 4.5 produces about 30 percent more tokens, depending on the content. Review `max_tokens` and cost estimates.

**2. Does the answer change when the starting model is Claude Sonnet 5?**
Yes. Claude Sonnet 5, Sonnet 5.5 and Haiku 5.5 use the same tokenizer as Claude Sonnet 5.6. Compare usage on a few complete requests anyway, whatever the starting model, because the API can add a different number of tokens for the system prompt and tools.

**3. An 800-token prompt was too short for prompt caching on Claude Sonnet 5. Is it long enough now?**
It is. The minimum cacheable prompt on Claude Sonnet 5.6 is 512 tokens. Claude Sonnet 5, Sonnet 4.6, Sonnet 4.5 and Sonnet 4 required 1,024 tokens, and Claude Haiku 4.5 required 4,096.

**4. How does the token use of a 2,000×1,500 photo change from Claude Haiku 4.5?**
It grows to about 2.5 times as many tokens. Per-image limits rise from 1,568 to 2,576 pixels on the long edge and from 1,568 to 4,784 visual tokens, compared with Haiku 4.5, Sonnet 4.6, Sonnet 4.5 and Sonnet 4.

**5. Why might a 40-turn tutoring chat cost more than on Claude Sonnet 4.5, apart from tokenization?**
Claude Sonnet 5.6 keeps earlier turns' thinking in context, where it is billed as input. The same difference applies to moves from Sonnet 4 and Haiku 4.5. Relative to these three models, the context window and output limit are also larger.